A contributor browsing a checkout of Anthropic's anthropics/commerce-agents repository finds a hidden folder of workflow instructions that Git does not track, and asks how the agent learns to open them when the usual loading tool is missing.

The folder belongs to `merchant_agent_sdk`, which runs the merchant agent on the Claude Agent SDK. Its `ensure_project_skills` function links `../skills/*` into the package directory's gitignored `.claude/skills/`, and the options allow the `Skill` tool for those skill names. The static prompt from `merchant_agent.prompt` carries the same index of skills. It also includes `SKILL_TOOL_ADAPTER`, defined in `commerce_common/agent_sdk.py`, which points the model at `Skill` instead of `load_skill`. The skills are therefore reused from the shared directory, while the SDK does the loading.